**Before and after Claude at Charm Industrial**

Charm Industrial, a carbon removal company, sells carbon removal credits, which are verified certificates for CO₂ permanently taken out of the atmosphere. Anthropic's case study on Charm describes how its verification and marketing work changed once it adopted Claude. The results below are those reported in that case study.

| Area | Before Claude | With Claude |
|---|---|---|
| Verification time | Carbon audits took three to six months. | An automated verification system completes the work in days. |
| Revenue | Work completed in January would not generate revenue until mid-year. | Revenue is recognized faster and cash flow has improved. |
| Data handling | Manual collection and processing raised the risk of delays in identifying errors, which made corrections difficult and costly. | Improved data quality strengthens customer trust. |
| Marketing | The tasks required dedicated staff time. | Marketing operations agents powered by Claude automate them. |

The shorter audit also affects buyers. The case study says that major corporations purchasing credits receive their verified credits more quickly, which allows them to meet their sustainability commitments on schedule. Trust carries particular weight in this business because customers pay for a removal product that they will never physically see, although it can be tracked and measured.

On the marketing side, the agents handle three kinds of work: managing marketing backlogs, generating blog post drafts and supporting outbound communications.